**My understanding is that the carry-to-vol ratio in the LSEG FX carry command is carry over implied vol. Have I got that the right way up?**

You have. The `/analyze-fx-carry` command in the LSEG Financial Analytics Plugin (anthropics/financial-services) defines it with annualized carry on top and ATM (at-the-money) implied volatility underneath:

```
carry-to-vol ratio = annualized carry / ATM implied vol
```

The two inputs come from different steps of the workflow. Annualized carry is computed after the `fx_forward_price` call for the target tenor, and the ATM vol at that tenor is extracted from `fx_vol_surface`. The ratio is computed in the volatility step and is the figure the report leads with.